Sofia wrote a small script that tidies Claude Code's tool calls before they run. It added a custom tag of her own to each call and sometimes rewrote arguments. After an update, her tag vanished, and one call with a malformed argument was refused outright.

Her script is a hook, and it returns its rewritten arguments as `updatedInput`. Claude Code 2.1.300, released October 14, 2026, changed how that value is handled for PreToolUse and PermissionRequest hooks: it is validated like Claude's own input. Two results follow. Unknown keys are dropped, which explains the missing tag. Input that the tool rejects denies the call, which explains the refusal.

To keep her hook working, Sofia should put only keys the tool accepts into `updatedInput` and make sure each value is one the tool will take.